**How AI Fluency for Scientists (beta) is organized**

AI Fluency for Scientists (beta) on Claude Academy has six sections:

1. Lay the groundwork: a plan for collaborating with AI and rules for which data to share.
2. Give AI the context and goals it needs, in a form that persists between sessions.
3. Build good habits for working with AI, seven in all.
4. Learn to work agentically.
5. Find the edge of Claude's evolving capabilities.
6. Set benchmarks for the progress that matters to you.